**Glossary: vault, credential, resource and token in Claude Managed Agents (Go SDK)**

These terms appear in Go code that uses the beta Managed Agents API under `client.Beta`.

**Vault.** A container for credentials. Its operations, `New` and `Archive`, hang off `client.Beta.Vaults`. The vault has to exist before credentials go into it, because `vault.ID` is needed both for adding them and for attaching the vault to a session.

**Display name and metadata.** The readable label and the string-to-string map that are given to a vault at creation. This example records the ID that the user has in an external system:

```go
vault, err := client.Beta.Vaults.New(ctx, anthropic.BetaVaultNewParams{
    DisplayName: "Alice",
    Metadata:    map[string]string{"external_user_id": "usr_abc123"},
})
```

**Credential.** An entry inside a vault, such as the login for an MCP server. Credentials have a nested namespace, `client.Beta.Vaults.Credentials`, with `New` and `Update`.

**Session resource.** Something mounted into a session, such as a GitHub repository. Repositories are listed in the `Resources` field of `anthropic.BetaSessionNewParams`, next to `Agent`, `EnvironmentID` and `VaultIDs`, so they are attached by the `client.Beta.Sessions.New` call that creates the session.

**Repository token.** The `AuthorizationToken` on an `OfGitHubRepository` resource. It is configured apart from the GitHub MCP credential, which lives in a vault named in `VaultIDs`. One session can carry both.

**Rotation.** Replacing a secret with a newer value. `Vaults.Credentials.Update` does this for a vault credential, and `Sessions.Resources.Update` does it for a repository token.

**Archiving.** A vault operation that needs the vault's ID and a params struct with nothing in it:

```go
_, err = client.Beta.Vaults.Archive(ctx, vault.ID, anthropic.BetaVaultArchiveParams{})
```